A developer upgrading a spreadsheet-formula helper to Claude Opus 5.6 is filling in the product's data-flow notes and needs to state how long traffic to this model is kept.

For Claude Opus 5.6, 30-day data retention is required unless the organization qualifies to use the model with Zero Data Retention (ZDR). What the developer writes depends on the organization's standing.

If it is eligible for Enterprise Frontier Safeguards (EFS), it can use EFS for Claude Opus 5.6. EFS is a beta form of ZDR in which Anthropic doesn't retain prompts and responses, and encrypted Sealed Safety Data is written to storage the customer owns. If the organization already has a Legacy ZDR arrangement, EFS might not be needed, so the first step is checking whether Claude Opus 5.6 can be used under Legacy ZDR. Without qualifying for ZDR, the notes should say 30 days.